**Questions and answers: mid-conversation system messages in Claude agent loops (Messages API)**

A mid-conversation system message is a message with `"role": "system"` added to the `messages` array at the point where an instruction begins to apply. Supported models include `claude-opus-5-6`, Claude Sonnet 5.5 and Claude Haiku 5.5.

**Why not simply add a line to the top-level `system` field?**
Even one extra sentence there changes the hash used by prompt caching. The system prompt misses the cache, and so does each cached message that follows. An instruction placed at the tail of the history leaves the earlier content intact, so the existing cache entry is still matched and just the appended message is processed as new input.

**A user sent a follow-up while tool calls for the previous request were in progress. How should it be delivered?**
Wait for the next tool result and pass the follow-up along as a system message after it. This lets the model incorporate the input into the task under way without abandoning that task for what looks like a fresh request.

**Does that placement apply to every supported model?**
No. With Claude Sonnet 5.5 and Claude Haiku 5.5, keep the follow-up in the `user` message that carries the tool results, as a `text` block positioned after the final `tool_result`.

**Can a system message authorize something costly for the rest of a session?**
Yes. A session-level mode can give standing consent this way, for instance to launch multiagent workflows automatically. The pattern has three parts: the initial grant, a short refresher repeated every several turns, and an exit notice when the mode is switched off.